Legal Brain Agent, written 「LegalBrain エージェント」 in Japanese, is a plugin listed on the Claude marketplace at claude.com/marketplace/plugins/legal-brain-agent. Its listing opens with the line 「日本最大級の法律データベースを基盤にした、法務特化AIエージェント」, which describes it as an AI agent specialized in legal work and built on one of Japan's largest legal databases. The marketplace page describes the plugin in both Japanese and English and carries an "Add to Claude" link.